"Remove" is the menu item that takes a plugin marketplace out of Claude. A marketplace is a collection of plugins, either built by Anthropic or added from a Git repository. To remove one, find it in the Plugins section of Customize, click the menu button in the right corner, and select "Remove." The steps also work for Knowledge Work, the marketplace that is added by default.